Two neighboring highlights in a screenplay coverage tool appear to collide: one reference ends at character 20 and the next begins at 20. The developer suspects an overlap and considers shifting the second by one.

No shift is needed. In the Claude API's citations feature, every end index is exclusive, so the position it names is outside the citation. For plain text, a `char_location` citation from 0 to 20 covers characters 0 through 19, and the following one, from 20 to 36, starts right after it. Python slicing reproduces both:

```python
text = "The grass is green. The sky is blue."
text[0:20]   # "The grass is green. "
text[20:36]  # "The sky is blue."
```

Scripts uploaded as PDFs follow the same rule. A `page_location` citation of page 5 has `start_page_number` 5 and `end_page_number` 6; page numbers count from 1, character indices from 0. This holds for `claude-opus-5-6` and the other active models.